**Hookify rules only show warnings, right? They can't actually stop anything?**

That's mistaken. A rule in Hookify, the Claude marketplace plugin for building behavioral guardrails out of markdown files, can do either of two things with an unwanted behavior: warn about it or block it. The plugin's listing gives three examples of behaviors that such rules can cover: dangerous bash commands, debug code in production files, and hardcoded credentials. A warning-style rule could come from an instruction like `/hookify Warn me when I use rm -rf commands`, where /hookify is the plugin's command for creating rules. Both kinds of rule are defined without writing code.